Registering, checking, or attaching an Amazon S3 bucket with cURL means supplying an API version, a beta value, and an access token with the `org:admin` scope. For customer-owned storage in Enterprise Frontier Safeguards (EFS, beta), the version `2026-10-21` goes in `anthropic-version`, the beta value `efs-2026-10-01` goes in `anthropic-beta`, and the token goes in `authorization` as a bearer token. The cURL header options for these Admin API requests look like this:

```bash
-H "authorization: Bearer $ANTHROPIC_AUTH_TOKEN" \
-H "anthropic-version: 2026-10-21" \
-H "anthropic-beta: efs-2026-10-01"
```